**Q: What does Terraform sign with for Claude Managed Agents on Bedrock? Worried about a CI runner using the wrong AWS account.**

When `platform = "bedrock"`, the Anthropic Terraform provider signs requests with AWS credentials. It takes them from the default AWS credential provider chain, or from the profile named in `aws_profile`.

The required `aws_account_id` argument covers your concern. Unless the credentials belong to that account, the provider stops.

```hcl
provider "anthropic" {
  platform       = "bedrock"
  aws_region     = "us-east-1"
  aws_account_id = "123456789012"
  aws_profile    = "agents-ci"
}
```

A runner holding credentials for any account other than `123456789012` can't proceed with this block. Note that the argument is `aws_profile`; the provider's `profile` argument isn't available for Claude Managed Agents on Amazon Bedrock.